**First time trying visual output from Claude. I need a deck for a product kickoff. What's a good starting prompt?**

Claude's latest models, including Claude 4.6 and later, create presentations, animations and visual documents with strong instruction following, and the first attempt is usually usable. For the best results, ask for a professional presentation and name the design qualities that you want:

```text
Create a professional presentation on [topic]. Include thoughtful design elements,
visual hierarchy, and engaging animations where appropriate.
```

Swap `[topic]` for your subject, such as your product kickoff. The second sentence makes three requests: thoughtful design elements, visual hierarchy, and engaging animations in the places where they're appropriate.